**How do I put a user into an RBAC group with Terraform? I'm new to the Anthropic provider.**

Use the `anthropic_rbac_group_member` resource from the Anthropic Terraform provider, whose source address is `anthropics/anthropic`. The resource manages a User's membership in an RBAC Group. It has two required arguments, both of type String: `rbac_group_id`, which is the ID of the RBAC Group, and `user_id`, which is the ID of the User.

```terraform
resource "anthropic_rbac_group_member" "example_rbac_group_member" {
  rbac_group_id = anthropic_rbac_group.example_rbac_group.id
  user_id       = "user_01WxYzAbCdEfGhJkMnPqRsTu"
}
```

The provider is in public beta. Anthropic notes that as development continues, there may be breaking changes that require updates to your configuration.